Kenji maintains an in-house proxy that serves Claude models to his logistics firm's staff, and it sends nothing on the stream until the model produces output. He notices attempts failing about six minutes into a silent response and wonders where that figure comes from.

Claude Desktop on third-party (3P) treats a stream without keep-alive pings (SSE `ping` events or `:` comment lines) in a specific way. Each attempt fails a minute or so after `inferenceStreamIdleTimeoutSec` seconds of silence. With the default of 300, that matches what Kenji sees. To allow longer silences he can raise this gateway-only key, available since version 1.44121.1, up to 1,800, though values above 900 change nothing further on the Code tab. A separate ceiling covers an attempt that receives no response headers: it fails after 15 minutes at most.